Readers can trace a change in fair value when the inputs sit side by side. Revenue growth and EBIT margin appear as old → new figures, terminal growth and the weighted average cost of capital (WACC) are listed with the template label "(unchanged)", and the block closes with `Updated DCF fair value: $XXX (prior: $XXX)`. This is the DCF (discounted cash flow) Update, which belongs to the 1-2 page Updated Valuation that begins pages 8-10, Valuation & Estimates, in the earnings-analysis skill's report template from the earnings-reviewer plugin in anthropics/financial-services.